**Q: Are users from the Compliance API's org member list alphabetical, or newest first?**

Neither. The `data` array returned by the Claude Compliance API endpoint `GET /v1/compliance/organizations/{org_uuid}/users` is sorted by organization join date in ascending order. The member who joined the organization earliest comes first, and more recent joiners come later in the list.

The array holds current members of the organization. The endpoint's query parameters are `limit` (the maximum number of results) and `page` (the pagination token), so if you want the members ordered alphabetically, collect them and sort on `full_name` or `email` in your own code.